Setting `async_tools` on a new session in Claude Managed Agents (beta, header `managed-agents-2026-04-01`) makes the API verify model support in two places. First comes the agent's own model, evaluated after any configuration overrides are applied. Second comes the model of every predefined agent that the agent lists, including one the session never starts. The advisor's model is exempt. An unsupported model produces a 400 with code `async_tools_unsupported` and the text `does not support async tools`.